A permission policy in Claude Managed Agents (beta) governs how calls to one built-in tool are handled. It is set with `permission_policy` on that tool's entry in the toolset's `configs` array, the array of per-tool settings. Java and PHP spell the field `permissionPolicy`, while C# and Go spell it `PermissionPolicy`. Depending on the policy, the tool's calls run without confirmation, require confirmation, or go to the server, which evaluates each call.